Claude Enterprise's three admin roles, Admin, Owner and Primary Owner, differ in which settings they can change. An Admin manages members, for example by inviting them, but not billing. An Owner can take every admin action, including editing caps and viewing billing, except granting or removing the Primary Owner role. The Primary Owner can take all of these actions, that last one included.